Writing a help center address into the system prompt looks like a natural way to point an agent at it, yet on Claude Managed Agents (beta) that does not let the agent open the page. Listing it in the agent's configuration, `allowed_domains` included, fails too. So does having it surface in a `bash` or other sandbox tool's output, an MCP tool result, an attached file, or text Claude produced. The working approach is to send the URL inside a user message, which is a source that `web_fetch` accepts.